**Narrowing an automation that reaches everywhere**

During prototyping, a developer of an invoicing tool let the deploy job's federation rule work across the whole organization. Now it should work only in the billing workspace.

With the Anthropic Terraform provider, make two edits to the `anthropic_federation_rule` and apply them together: turn `applies_to_all_workspaces` to `false`, and give the rule its own `workspace_id`.

```hcl
applies_to_all_workspaces = false
workspace_id              = "wrkspc_00000000000000000000000"
```

Replace the placeholder with the billing workspace's ID. After that single apply, the rule is enabled only in the workspaces listed in its `workspace_ids` attribute.

That list can contain more than the workspace just set. Each `anthropic_federation_rule_workspace` resource enables the rule in an additional workspace, and someone may have enabled it elsewhere outside Terraform. Read `workspace_ids` after applying to see exactly where the rule still works.